The `sandbox` block in Claude Code managed settings, the policy an organization deploys to every developer's machine, is validated one field at a time from Claude Code v2.1.283 onward. A single invalid value therefore doesn't cause the whole block to be dropped. The warning for a bad field names that field and explains what happens to it. Versions before v2.1.283 behave differently: an invalid value anywhere outside `credentials` makes them drop every `sandbox` field except `credentials`.